**A while back I installed an MCP connector plugin from anthropics/life-sciences. It'll keep getting updates from there, won't it?**

It won't. The repository, which hosts the Life Sciences Marketplace for Claude Code, has been refocused on skills, the domain-specific workflows that extend Claude's expertise. As a result it no longer carries MCP connector plugins, and the README states that a connector plugin you installed from it "will no longer update from this marketplace." The old code has not vanished, though: earlier versions remain available in the repository's git history. What the marketplace lists now is four skills: Clinical Trial Protocol, Scientific Problem Selection, Clinical Trial Forecast and Binder Gauntlet.